Six pieces of information belong in the record of an incoming data subject request. The entry notes when the request arrived, what type of request it is, who made it, which regulation applies, when the response is due, and which handler has been assigned to it. This logging format is set out in the compliance-check skill, one of the skills in Anthropic's Legal Productivity Plugin for in-house legal teams.